**Two Claude Opus 5 documents with similar names: the system prompt and the system card**

The word "system" begins both titles, which makes the two easy to swap in conversation. They are separate documents, published in separate places, about separate subjects.

| | System prompt | System card |
| :--- | :--- | :--- |
| What it is | The prompt Claude Opus 5 uses on claude.ai and in the Claude apps | A record of safety evaluations and deployment decisions for Claude Opus 5 |
| Where it is hosted | The release notes on platform.claude.com | anthropic.com |
| Address | https://platform.claude.com/docs/en/release-notes/system-prompts/overview#claude-opus-5 | https://www.anthropic.com/claude-opus-5-system-card |

The system prompt is text that the model runs with. When a person chats with Claude Opus 5 on claude.ai or in one of the Claude apps, that prompt is in use, and its wording is public. A reader can open the system prompts release notes and go to the Claude Opus 5 entry through the `#claude-opus-5` anchor. The published prompt is described as the one for claude.ai and the Claude apps, so any statement about it should carry that scope.

The system card is text about the model. It reports how Claude Opus 5 was evaluated for safety and what was decided about deploying it.

A quick way to choose is to look at the verb in your question. "What prompt does Claude Opus 5 *use* in the Claude apps?" leads to the system prompt. "How was Claude Opus 5 *evaluated*, and what deployment decisions were made?" leads to the system card. Both concern Claude Opus 5 specifically, a legacy model released on July 24, 2026.